`coworkTabEnabled`, `chatTabEnabled` and `chatAdvancedFileAnalysisEnabled` are Claude Desktop settings for third-party (3P) deployments that v4.16336.0 (2026-11-03) deprecated. `desktopHome` replaces all three, and the app was set to stop reading them at 12:00 PM PT on December 17, 2026. Removing them needs care: where they keep both Chat and Cowork off, taking them out turns both on unless `desktopHome` is `off`.